Anthropic's webinar "Claude for Nonprofits: Moving Your Workflow Beyond Chat" centers on a live grant writing demonstration. The same input is run four ways, through Chat, a Project, a Skill and a Connector, with a pause at each step to name what changed. Donor data analysis then goes through the same pattern at a faster pace, to show that the pattern transfers to another workflow.